Oleg's document assistant loads a remote workflow that says "see `references/GUIDE.md`". The model has been told neither where the workflow lives nor which server holds it, so it has no full address to request.

SEP-2640, the Model Context Protocol (MCP) Skills Extension (created 2026-04-23, status Final), covers this in its illustrative host sketch. A skill is a directory containing `SKILL.md`, and relative references resolve against the skill's root directory, exactly as on a filesystem. `references/GUIDE.md` becomes `skill://<skill-path>/references/GUIDE.md`.

Oleg's host should tell the model the originating server and the base URI, for example by stating both in the result of the skill-loading tool `read_skill`. The model can then call the resource-reading tool `read_resource` against the right server. When the skill's entry carries a `resources` array, the manifest of its files, the host verifies each such read against it.